**Does calling approve on an already-approved connector request throw an error?**

No. Approve Connector Request in the Claude Admin API accepts the call while the Connector Request's `status` is `pending` or `approved`. If it is already `approved` and the organization still has the Connector, the call enables nothing. Its only effect is to remove any Connector Request Block, the setting that stops members from asking for that connector. So a repeated call to `POST /v1/organizations/connector_requests/{directory_connector_id}/approve` can still change something when a block is in place. The status that gets refused is `denied`, which returns `400` with error code `connector_request_denied`. This applies to the Connectors API beta, which only Claude Enterprise organizations can use.